A freelance content strategist has just installed a brand-writing plugin for a client and is unsure what to type to make it do anything. Tribe AI's Brand Voice plugin for Claude Cowork has three features, and each is started by a slash command, an instruction typed with a leading slash. Brand Discovery searches connected platforms for brand materials. Guideline Generation turns those materials into guidelines. Brand Voice Enforcement writes content against the guidelines. The commands, in that order, are:

```
/brand-voice:discover-brand
/brand-voice:generate-guidelines
/brand-voice:enforce-voice
```

All three share the `/brand-voice:` prefix, so the strategist needs to remember only the part after the colon: `discover-brand`, `generate-guidelines` or `enforce-voice`.